**GitHub Actions workflows in riv2025-long-horizon-coding-agent-demo**

The riv2025-long-horizon-coding-agent-demo repository has five GitHub Actions workflows. `issue-poller.yml` is a cron job that finds approved issues every 5 minutes. `agent-builder.yml` invokes the session on AWS Bedrock AgentCore, the agent's container runtime. `deploy-preview.yml` builds and deploys to CloudFront on push. `deploy-infrastructure.yml` deploys CDK stack changes. `stop-agent-on-close.yml` kills the session when the issue is closed. A Boto3 script, `.github/scripts/invoke_agent.py`, is what starts the AgentCore session.